**`Stream` audio functions**

`Stream` is the media object that `client.getMediaStream()` returns in the Zoom Video SDK for Web, where `client` is the `VideoClient` singleton. The Zoom plugin's "Singleton Hierarchy: Navigation Guide" lists fourteen audio functions on it. The `userId` argument is optional for `muteAudio`, `unmuteAudio` and `isAudioMuted`. The nine action methods return `ExecutedResult`, while the queries return device lists, strings or a boolean.

```
startAudio(options?), stopAudio()
muteAudio(userId?), unmuteAudio(userId?), muteAllAudio(), unmuteAllAudio()
switchMicrophone(micId), switchSpeaker(speakerId)
enableBackgroundNoiseSuppression(enable)
getMicList(), getSpeakerList()            → MediaDevice[]
getActiveMicrophone(), getActiveSpeaker() → string
isAudioMuted(userId?)                     → boolean
```